**"Extra inputs are not permitted" names `defer_loading`. Which Claude Code version handles that?**

Update to v2.1.305 or later. From that version, when an `Extra inputs are not permitted` rejection names `defer_loading` or `tool_reference`, Claude Code sends the request once more with the tool search fields left out.

Be careful not to confuse this with v2.1.304, which added the retry for a different field, `context_management`. The `defer_loading` field is a beta-only part of tool search that Claude Code sends alongside an `anthropic-beta` header, so a gateway that drops the header should also be set to forward it.